**Troubleshooting: missing pages and blocked users in the Claude for Government organization admin portal**

**Symptom: opening the portal leads to a personal account page.**
This redirect is what happens to members with the standard **User** role. Within an organization, the portal is open to the **Owner** and **Primary Owner** roles. Check which role the person holds in that organization.

**Symptom: there is no Billing tab.**
The tab is conditional. **Billing** is listed in the navigation only when it applies to your organization, so its absence does not necessarily indicate a fault. Where it does appear, it shows the billing account that funds the organization, together with any spend caps.

**Symptom: there is no Group mappings tab.**
The same condition holds: the navigation includes **Group mappings** only if it applies to the organization. When present, this page links directory groups to seat tiers and roles, so that users who are added through your directory land in the right place automatically. A seat tier sets the models a member can use and how much, and a role sets what the member can manage.

**Symptom: members say that they cannot use Claude, and the cause is unclear.**
Open **Readiness**. It lists what is blocking users from using Claude and shows where each item is resolved, which saves searching the other pages one by one.

**Symptom: the organization is new and its setup was left incomplete.**
Use the **Setup wizard**, which exists to finish setting up a new organization. Afterward, look at **Readiness** to see whether anything still stands between your users and Claude.